An agency builds chat helpers for several retail brands and gives each brand a separate workspace. One federation rule lets the agency's deployment pipeline reach all of them. An engineer writing the shoe brand's job asks how Terraform will know which workspace is meant.

With the Anthropic Terraform provider on the Claude API, a pipeline authenticates through a Workload Identity Federation profile. This is a JSON file, saved as `configs/<name>.json` in the configuration directory, that names the federation rule, service account, organization and identity token file. When the rule covers all workspaces, or more than one, the profile file's `workspace_id` setting names the workspace to use.

The engineer puts the shoe brand's workspace ID in `workspace_id` within that profile file. The job then sets `ANTHROPIC_PROFILE` to the profile's name, and the provider uses that workspace.